**Q: A reviewer flagged my hill-climbing round because the diff touches both the system prompt and two tool descriptions. Did I break "one idea per round"?**

Not necessarily. In eval hill-climbing on a Claude-powered app, the rule counts hypotheses, not files or lines. Each round should test a single explanation of why cases fail, and the patch for that explanation may need edits in several places. If all three edits address the same suspected cause, the round is fine: whatever the score does, you know which idea to keep or revert. It breaks the rule if the edits chase unrelated causes, because then a gain can't be attributed and a loss gives no clue about which part to undo.